Sending back a weather reading for New York might be followed by a final text answer, or by another tool call: Claude, here requested as `Model.CLAUDE_OPUS_5_6`, can ask for further tools once it has results in hand. Hand-written Java code therefore needs a `while` loop where a single `if` would fall short. In the Anthropic Java SDK, the test compares the stop reason of the latest `BetaMessage`, the beta response type, with `BetaStopReason.TOOL_USE`:

```java
while (response.stopReason().map(BetaStopReason.TOOL_USE::equals).orElse(false))
```